**Nested attributes of `items.sources.enabled` and `items.sources.environment_id`**

`items.sources.enabled` and `items.sources.environment_id` belong to the `anthropic_beta_claude_tag_slack_workspaces` data source of the Anthropic Terraform provider (public beta). They name the settings level that the `enabled` and `environment_id` settings come from. Both have the same six read-only nested attributes for that level: `default`, `slack_channel`, `slack_default`, `slack_grid_channel`, `slack_parent_channel` and `slack_workspace`.

```
items.sources.enabled.default
items.sources.enabled.slack_channel
items.sources.enabled.slack_default
items.sources.enabled.slack_grid_channel
items.sources.enabled.slack_parent_channel
items.sources.enabled.slack_workspace
```